The enterprise deployment overview is one of the reference guides that Claude Academy lists for deploying Claude Code across an organization. Alongside it, the "Set up and govern Claude Code" page links three dedicated guides for cloud platforms: one for Amazon Bedrock, one for Google Vertex AI, and one for Microsoft Foundry.